`unset ANTHROPIC_AUTH_TOKEN` lets you keep using a shell after an admin session with Claude's `ant` CLI. The admin sign-in steps unset `ANTHROPIC_API_KEY` and export an admin token to `ANTHROPIC_AUTH_TOKEN`, and those two changes affect only the shell in which they ran. After unsetting the token, set the API key again if you use one. Closing the shell is the alternative way to undo both.

```bash
unset ANTHROPIC_AUTH_TOKEN
export ANTHROPIC_API_KEY=sk-ant-api03-...
```